**Can I jump into the middle of Anthropic's agent walkthrough?**

Skipping ahead works in Anthropic's guided walkthrough for building a calendar agent on the Claude API, because any of its five programs can be copied into an empty file and run alone. Read in order, they introduce one new concept apiece: the path opens with one tool and one turn, has the developer write the agentic loop manually, and finally swaps that loop for the SDK's tool runner abstraction. The stated span is from a single tool call to a production-ready agentic loop. The five programs are called rings, and the tutorial's title is "Build a tool-using agent".